# Worked example: registering and authenticating Claude for auto-connect over an MCP tunnel

A team runs an MCP server and its authorization server on the same MCP tunnel and wants Enterprise Managed Auth, the auto-connect feature of Claude Team and Enterprise plans in which Claude exchanges a signed identity assertion for an access token. The team must decide which OAuth client Claude uses. Dynamic Client Registration isn't supported, which leaves two options.

**Option A: create a client.** The team creates a client, and the administrator enters it as **Your own OAuth client**. Claude's token request carries that client's ID as `client_id`. If the client has a secret, the server requires it and accepts `client_secret_post`, because Claude sends the secret in the request body.

**Option B: accept Claude's Client ID Metadata Document.** Here `client_id` is the document's URL. The team also wants signed client assertions, so its metadata includes:

```json
{
  "token_endpoint_auth_methods_supported": ["private_key_jwt"]
}
```

Listing `private_key_jwt` changes the ID that Claude presents to `https://claude.ai/oauth/mcp-oauth-client-metadata/confidential_client`. The server accepts this ID alongside the public document's URL. To verify the client assertion, it uses the keys at the `jwks_uri` named in the `confidential_client` document.

**Network rules.** Under either option, the authorization server needs outbound HTTPS to the issuer of the identity assertion in order to fetch keys: `identity.anthropic.com`, or the identity provider. Option B adds `claude.ai` to the list.

The team picks option B with Claude-issued assertions, allows outbound HTTPS to `identity.anthropic.com` and `claude.ai`, and accepts both client IDs.